`io.modelcontextprotocol/tasks` is the identifier of the Tasks extension in the Model Context Protocol (MCP). In the 2026-07-28 schema, a server declares support for Tasks by using this identifier as a key in the `extensions` field of its `ServerCapabilities`, the type describing what the server may support. The empty object as the value indicates support with no settings.

```json
{
  "extensions": {
    "io.modelcontextprotocol/tasks": {}
  }
}
```